**I'm deep into a long Claude Code conversation and just hit my Opus limit. Any catch if I swap models to carry on?**

There is one: you lose the benefit of the prompt cache on the next request. Each model has its own prompt cache, so what was cached for the Opus model isn't available to the model you move to. After you switch with `/model`, the next request re-reads the entire conversation with no cache hits.

The switch does get you working again, because the Opus limit on a subscription plan applies only to requests to the Opus family. The same logic and the same cache effect apply when you hit the Sonnet limit and move to a model outside the Sonnet family.